The more a developer knows about how human agents handle particular support cases, the better that developer can work with a model to do the same job. That knowledge covers the team's way of prioritizing, its treatment of ambiguous or edge-case tickets, and the failure cases of any automated rules or workflows in place. It also covers whether routing selects a tier of support or a product specialist, and what decides the SLA (service level agreement) or service offering. Gathering these answers is the step that precedes automating ticket routing with Claude.